**The hidden-credentials list of the Claude Code Bash sandbox**

On macOS, Linux, and WSL2, Claude Code v2.1.341 or later hides these locations from sandboxed shell commands by default, except in some Claude Desktop sessions:

| Credentials | Hidden location |
| :- | :- |
| SSH | `~/.ssh` |
| AWS | `~/.aws` |
| Google Cloud | `~/.config/gcloud` |
| Azure | `~/.azure` |
| Okta | `~/.okta` |
| Vault | `~/.vault-token` |
| Terraform | `~/.terraform.d/credentials.tfrc.json` and `~/.terraformrc` |
| GnuPG | `~/.gnupg` |
| Claude Code | Its sign-in token files |

Within `~/.ssh`, `known_hosts`, `allowed_signers`, and up to 100 `*.pub` files remain readable.